**`weather-server-rust` with the Rust MCP client**

`weather-server-rust` is the Rust weather server from the Model Context Protocol (MCP) server quickstart. To use it with the Rust client from the MCP "Build an MCP client" tutorial, build the server first. Then start the client, passing the path of the built `weather` binary as the server command, with a command similar to this one:

```bash
cargo run -- ../weather-server-rust/target/debug/weather
```